Ribosomal content is the percentage of a cell's counts that come from ribosomal protein genes. The scverse quality control guidelines in the single-cell-rna-qc skill of Anthropic's bio-research plugin match these genes by prefix: 'Rpl'/'RPL' for the large subunit and 'Rps'/'RPS' for the small subunit. The metric can indicate cell state or contamination. The guidelines add that high ribosomal content isn't always bad, because metabolically active cells have more ribosomes.